# Questions and Answers: Counting Votes on an MCP SEP

SEP-3398 (accepted 2026-10-14) sets the voting rules for SEPs, the proposals of the Model Context Protocol.

**Who opens the vote, and where?**
After the proposal is presented at a Core Maintainer meeting, the named maintainer sponsor opens it in the maintainer Discord server. It is a recorded vote lasting seven calendar days, and the SEP PR links to the record.

**What must the record show?**
It states which revision is under vote, when voting closes, and who is eligible.

**Who may vote?**
The current Core Maintainer group, as recorded at the moment voting opens. Lead Maintainers are part of it, and emeritus members are not.

**How many yes votes are required?**
More than half of all eligible voters. With a hypothetical ten eligible voters, six must vote in favor.

**Seven of those ten attended and five voted yes. Is the SEP accepted?**
No. Five is a majority of the attendees but only half of the eligible group. Absences and abstentions never count as approval.

**Is it rejected, then?**
Not unless a majority voted to reject. With five in favor, one against, and the other four abstaining or absent, the proposal returns for revision or later review. Six of the ten voting to reject would produce a rejection.

**What happens once voting ends?**
The sponsor records the tally, decision, rationale, and follow-up on the SEP PR and updates its status under the existing guidelines.

**Do these rules replace MCP's governance arrangements?**
They do not. Lead Maintainer authority continues as before, and a proposal amending governance is held to SEP-2085, whose proposal, comment-period, and approval requirements are stricter.